A screenwriting partner app holds a sixty-message thread about a three-act outline. Before shrinking it, the developer wonders how much of the thread Claude will fold in: the oldest part, some share of it, or everything.

The answer under on-demand compaction, a beta feature of the Claude API, is everything in the request. When the app sends the thread with `"compaction": {"type": "summarize"}` and the `compact-2026-09-04` beta header, the API summarizes each message it was given, once. If all sixty are sent, the returned `compaction` block covers all sixty.

Afterward the app removes those messages and puts the block first in `messages`. Claude then gets the summary at the spot the original messages occupied, followed by the writer's next turn. The thread has to fit the model's context window when it is sent, so the app should compact before it grows past that size.